A fact-checker searches for a speech that a politician supposedly gave years ago, and the search comes back empty. She is tempted to write that the speech never took place. Twinkle Hub, an open data service in the Claude marketplace, describes a design meant to prevent that mistake. According to its listing, results carry the date range that the service actually holds. When nothing matches, Twinkle Hub says that the query found nothing within the collected range, and the stated purpose is to keep a user from concluding that the event never happened. An empty result from Twinkle Hub is therefore a statement about its collection. The fact-checker should compare the date of the alleged speech with the reported range before drawing any conclusion.